Transcript data reaches an external session store during a Claude Agent SDK query, as the query runs, and it arrives in batches of entries. What the store receives are JSON-safe objects, each matching a single line of the JSONL file that the SDK keeps locally. The method that accepts these batches is `append`, which every `SessionStore` is required to implement. In the Python SDK it is declared as follows:

```python
async def append(
    self, key: SessionKey, entries: list[SessionStoreEntry]
) -> None: ...
```